**How plugin-dev's reference pairs authentication methods with MCP servers**

The plugin-dev MCP authentication reference concludes by telling Claude Code plugin developers to choose the method that matches their Model Context Protocol server's requirements. OAuth is for cloud services and is described as the easiest for users. Bearer tokens are for API services. Environment variables are for stdio servers, and dynamic headers are for complex auth flows.